**Q: The creation event for our telemetry destination has no `endpoint_url` inside `traces`. Does that mean traces have nowhere to go?**

No. In a `platform_telemetry_destination_created` activity from the Claude Compliance API feed (`GET /v1/compliance/activities`), `traces.endpoint_url` describes a separate traces URL, and it is omitted when the destination has none. Traces then go to the destination's whole endpoint URL plus `/v1/traces`. The whole URL includes any path, which the activity's top-level `endpoint_url` normally leaves out, so appending `/v1/traces` to the logged value may not give you the exact address.

When a separate traces URL exists, the field shows its scheme, host and port with no path, such as `"https://collector.example.com"`. Older events can carry the whole URL as stored. Whether traces are sent at all is shown by `traces.enabled`.